**Inherited a system prompt. Claude Sonnet 5.5 rarely searches and answers from training knowledge. Add instructions or cut some?**

Cut first. Look for phrases that discourage tool use, such as "only use tools when strictly necessary" or "minimize tool calls," and delete them. Once those are gone, and provided your product gives Claude Sonnet 5.5 a search tool, put this in the system prompt:

```text
Use the search tool to check specifics that may have changed since your training, such as what is allowed, required, or charged, even when you feel confident. For researched work such as a report or a comparison, gather current sources rather than writing from your training knowledge.
```

The first sentence covers quick checks of changeable details, and the second covers longer researched work.